**`domain_already_exists` after adding a domain entry**

`domain_already_exists`, returned with status `409` when you add a domain entry to a Bundle, tells you that an equivalent entry is already in place. A domain entry allows or blocks hosts, and the existing one has the same `match` and `action` as yours. Because it has the same effect, use it in place of a new entry. Its ID is in `error.details.domain_id`. This applies to the Claude Tag API, a beta offered to Claude Enterprise organizations only.